Image and PDF page caps on the Claude API vary with the model's context window. One request can carry up to 600 images or PDF pages, but a model with a 200k-token context window accepts up to 100. Staying under the cap does not settle the matter of size: with many images or large documents, a request might hit the API's request size limits while it is still below the token limit.